A museum cataloguer named Tomás started a job in the morning that asks Claude to describe his collection items in bulk. After lunch the curator changes the house style, and Tomás assumes it is too late to call the job off because it has been running for a while.

Elapsed time is not the test. In the Claude API's Message Batches API, a Message Batch can be canceled at any time before its processing ends. If the batch is still being processed, Tomás can send a POST to `/v1/messages/batches/{message_batch_id}/cancel`, the beta cancel endpoint, with his batch's ID in the path. The batch then moves into a `canceling` state, where in-progress, non-interruptible requests may still be finished before the cancellation is final.